An on-call engineer at a small online shop spends her evenings switching between a chat window with Claude and several browser tabs of production logs. She wants one place where she can look through what her live systems recorded, chase down a reliability or security problem, and learn why it happened.

The Claude marketplace lists a connector for this: Sazabi, an AI-native observability and security platform. Observability here means watching live systems through the logs and traces they produce. According to the listing, the Sazabi connector lets users search production logs, investigate reliability and security issues, and get root causes without leaving Claude. To set it up, she opens the Sazabi page in the Claude marketplace and selects "Add to Claude", which opens in a new tab.